The `extra_body` argument of `client.chat.completions.create` adds extra fields to the request body in the OpenAI Python SDK. Claude's OpenAI SDK compatibility layer relies on it for `thinking`, since the OpenAI SDK defines no such parameter. This call gives Claude Sonnet 4.6 a thinking budget of 2,000 tokens:

```python
import os

from openai import OpenAI

client = OpenAI(
    api_key=os.environ.get("ANTHROPIC_API_KEY"),
    base_url="https://api.anthropic.com/v1/",
)

response = client.chat.completions.create(
    model="claude-sonnet-4-6",
    messages=[{"role": "user", "content": "Is 1,001 a prime number?"}],
    extra_body={"thinking": {"type": "enabled", "budget_tokens": 2000}},
)
```

The response will not include the thinking itself.